Some product descriptions from Hana's furniture store generator end neatly, while others break off mid-sentence. She has been eyeballing the last character for a period to guess which are complete. Claude on Google Cloud's Vertex AI checks three conditions after generating each token, a small chunk of text such as a word. The first is max tokens reached: it has hit the limit specified in the request. The second is a natural ending: it generated an end-of-sequence token, an invisible signal that it has concluded. The third is a stop sequence: it encountered a predefined stop phrase. Hana does not have to guess which one applied, because the response that Vertex sends to her server includes a stop reason stating why the model stopped generating.